A typo in a hostname could send a gateway token to somebody else's machine. That worry stops a developer at a piano dealership just as he is about to repoint the company's prompt checker at its new version.

Inference hooks, the Claude Enterprise feature that sends prompts and tool calls to an AI security server for a verdict, already guard against stored credentials following an edit. Changing the **Endpoint URL** clears all stored values of the **Custom request headers**, the static headers that let the server authenticate the caller. Saved credentials therefore never travel to a new destination.

The cost is a manual step. Stored values are never shown again, so he should gather them first. Then he clicks **Edit**, enters the new `https://` URL, checks it, re-enters every header value and saves.